Priya's company runs GitLab on its own server. She opens every merge request by hand, then spends the afternoon chasing red pipelines, and she assumes coding assistants only handle public hosts.

Claude Code's `/ship` command opens a pull request (GitLab says merge request), reviews the change, and has Claude work on feedback and failing checks. Its companion `/steward` skips the review on an open one. Both can connect to a self-hosted GitLab or Bitbucket Data Center server, with Claude Code v2.1.348 or later.

Priya should first check how her session signs in. The connection doesn't work with a Claude API key, a cloud provider, a Claude apps gateway, or a HIPAA-ready organization. She should connect only a server she trusts, since it receives her saved password or token.

A colleague on GitHub Enterprise takes a different route, signing in with the GitHub CLI:

```
gh auth login --hostname <host>
```